How many places should a developer check for pricing on Claude through Amazon Bedrock? The count is three, split two to one between the companies involved. AWS contributes a pair: a page on its website, the Amazon Bedrock pricing page, and an entry in its user guide, the Bedrock pricing guide. Anthropic contributes the remaining one, titled "Cloud platform pricing".